Retrieve local session messages is the Compliance API endpoint that reads one local session's transcript, oldest-first by default. It is a GET request with the session's ID in the path. This curl command sends the `anthropic-version` header and passes the compliance API key as a bearer token:

```bash
curl https://api.anthropic.com/v1/compliance/apps/sessions/local/$LOCAL_SESSION_ID/messages \
    -H 'anthropic-version: 2026-10-21' \
    -H "Authorization: Bearer $ANTHROPIC_COMPLIANCE_API_KEY"
```